**Costs and poor fits of Claude Code agent teams**

Agent teams in Claude Code, an experimental feature in which a lead session coordinates multiple teammates, add coordination overhead and consume significantly more tokens than a single session. They work best when the teammates can operate independently. For sequential tasks, edits to the same file, or work with many dependencies, a single session or subagents (workers that run within one session) are more effective.